**`analyze_issue_with_seer` and the Sentry triage report**

`analyze_issue_with_seer` is the Sentry MCP tool that the Sentry triage agent (`managed-agents/sentry` in anthropics/claude-quickstarts, built on Claude Managed Agents) calls for its top-ranked issues to get Seer's root-cause analysis. If Seer is unavailable for the organization, the agent stops retrying and carries on with clearly labeled model hypotheses. The one-page report it writes states Seer availability explicitly and covers evidence, root cause and remediation guidance.